**My understanding is that bad deconvolution results on spatial data point to the single-cell reference, and that it should match the tissue. Is that what the bio-research plugin's scvi-tools skill says?**

That is correct. In its spatial deconvolution reference, the scvi-tools skill of Anthropic's bio-research plugin lists the cause of poor deconvolution as "Reference doesn't match" and gives the solution as "Use tissue-matched reference". Deconvolution estimates the proportion of each cell type at every spot of a spatial transcriptomics sample, and it relies on a single-cell reference with raw counts and cell type annotations. In the DestVI workflow, a CondSCVI model is trained on that single-cell dataset first, and the DestVI spatial model is then built from it with `scvi.model.DestVI.from_rna_model`.